An approval queue for Claude Managed Agents receives paused tool calls from two sources. Some are held because their resolved policy is `always_ask`, and they carry `evaluation: {"type": "always_ask"}`. Others are held because the server, evaluating them under the `auto` policy, came to no determination, and they carry `evaluation: {"type": "auto", "evaluated_permission": {"type": "ask", "reason_code": "indeterminate"}}`. To catch both kinds with one test, check the event's top-level `evaluated_permission`, which is `"ask"` in each case.